The `xlsx` skill in Anthropic's claude-agent-sdk-demos Excel demo illustrates its rule of writing formulas instead of hardcoded values with contrasting code. The wrong version computes a result in Python and stores the fixed number in the cell. The correct versions assign formula strings for a total, a growth rate and an average, leaving the calculation to Excel.

```python
# Wrong
total = df['Sales'].sum()
sheet['B10'] = total  # Hardcodes 5000

# Correct
sheet['B10'] = '=SUM(B2:B9)'
sheet['C5'] = '=(C4-C2)/C2'
sheet['D20'] = '=AVERAGE(D2:D19)'
```